Priyanka had just taken over as IT administrator at a logistics firm. Before touching anything, she wanted to see how the company's centrally controlled settings for Claude Code were currently arranged: which mode was active, and in what order the groups were ranked.

The beta organization section of the Claude API has a read endpoint for this, called Get Claude Code Managed Settings Configuration:

```
GET /v1/organizations/claude_code/managed_settings/configuration
```

It retrieves two things about the organization. One is its Claude Code managed settings mode. The other is its RBAC Group order, where RBAC stands for role-based access control. Changes go through a separate endpoint, a `POST` to the same path, so the `GET` request was the one that suited Priyanka's first look at the setup she had inherited.